Math Olympiad is a plugin listed in the Claude marketplace on claude.com. Its subject is competition math, and its listing names three contests as examples of the problems it is meant to solve: the IMO, the Putnam and the USAMO. The listing opens its description with the words "Solve competition math (IMO, Putnam, USAMO)" and also offers a link for viewing the plugin's source.